After acquiring a smaller competitor, a job-board company runs two Claude Console organizations. A test compares both against one saved snapshot of model names per throttle, and it fails for the newly acquired one.

The failure doesn't have to be a bug. In Claude Platform's Rate Limits API, each `model_group` entry has a `models` list holding the model IDs and aliases that count against that rate limit group. The list covers only the models that the organization has access to, so the same group can list different models in different organizations.

The tooling should read the lists separately for each organization, with that organization's Admin API credentials, and not share one snapshot. In Python:

```python
client = anthropic.Anthropic()

for entry in client.organization.rate_limits.list(group_type="model_group"):
    print(entry.models)
```

The `rate_limit_id` values used for setting workspace limits also differ among organizations and need the same per-organization lookup.